**Q: Someone told me `claude-sonnet-4-6` counts as retired under the Claude Cookbooks `model-check` rules. True?**

Not according to the command. The `model-check` command in anthropics/claude-cookbooks gives `claude-sonnet-4-6` as an example of a superseded model, which it defines as one that is still served but has a newer model in the same family. Its five examples of superseded models are:

- `claude-opus-5`
- `claude-opus-4-8`
- `claude-sonnet-5`
- `claude-sonnet-4-6`
- `claude-fable-5`

Retired or deprecated is a separate category, reserved for models that the model-deprecations page lists as Retired or Deprecated. The similar-looking `claude-sonnet-4-5` is among the command's examples for that category, while `claude-sonnet-4-6` is not.